**How to create an /on-brand skill in Claude Cowork**

These steps turn a team's brand documents into a shared skill, a reusable command called /on-brand.

1. **Collect the files.** Drag the documents Claude will use into a single folder on your machine. A folder named Brand / System-Source might hold `brand-guidelines-2026.pdf`, `voice-and-tone.docx` and `tokens.json`.

2. **Give Claude access to the folder.** Do this in the Claude desktop app. Claude reads the files and writes the skill definition back into the same folder.

3. **Create a project if you maintain the brand system.** Making a project from the folder lets later updates to the guidelines flow through.

4. **Add connectors.** Each tool Claude should work with needs its own connector, and permissions and access remain under your control. Connect Figma so that Claude can read published variables, type styles and components from the library file. Connect Notion so that it can pull the brand guidelines and voice doc from where your team keeps them.

5. **Select the folder and send the prompt.** With the folder chip showing in Cowork's chat bar, paste this text:

```text
Turn the brand docs in this folder into a shared skill called /on-brand. The skill should enforce our color tokens, typography, spacing, and voice rules on any content or UI it generates, and refuse off-brand patterns with a short reason.
```

Keep both the folder chip and the words "in this folder." Together they tell Claude that your guidelines are the authority, as opposed to whatever it knows about branding in general.